A code reviewer named Tomás has been asked to explain, step by step, what happens between a user starting an agent session and a container appearing on the team's Modal account. The team copied the Modal demo from anthropics/claude-quickstarts.

The sequence is in `modal_sandbox_webhook.py`, the demo's Modal app. First, it receives Anthropic's `session.status_run_started` webhook. Second, it verifies the delivery with `client.beta.webhooks.unwrap()`. Third, it drains the work queue of the self-hosted environment, where sessions wait to be claimed:

```python
client.beta.environments.work.poller(drain=True, auto_stop=False)
```

Finally, it starts one Modal Sandbox for each session it claims. Tomás can therefore write that the webhook prompts the app to act, while the queue determines which sessions get a Sandbox.